Anthropic's Claude Cowork product guide offers tips for meeting prep requests: name the people, the topic and the timebox. It says the synthesis becomes more useful the more specific the user is about what decision the meeting is about. The guide also says that asking Claude Cowork for the "top three" items rather than a dump forces better prioritization. Its example prompt names a 2pm meeting with Sarah Chen from Acme about the Q3 partnership review.